# Troubleshooting the browser use tool: lost references, short logs, missing models

These entries concern `browser_toolset_20260801`, the Messages API toolset through which Claude drives a browser that your application runs.

**Symptom: on a long scrolling list, Claude Sonnet 5.5 clicks by coordinates instead of using element references.**
Element references, such as `ref_3`, are provided on a best-effort basis. A virtualized list, a canvas-rendered interface or a page that re-renders on scroll might offer no stable ones. Falling back to screenshots and coordinate clicks is the expected behavior there. If a call names a reference that is no longer valid, return a specific error result:

```json
{
  "type": "tool_result",
  "tool_use_id": "toolu_01D7FLrfh4GYq7yT1ULFeyMV",
  "toolset_name": "browser",
  "is_error": true,
  "content": "Error: ref_3 is stale or not found on the current page. Re-read the page to get fresh references."
}
```

**Symptom: `read_network` or `read_console` lacks entries from earlier in a tab's life.**
Both members draw on your own browser automation. Activity from before the automation attached to the tab is not reported, and neither is anything the automation cannot capture. Check when your executor attached and which events it records.

**Symptom: a request that works on the Claude API with Claude Opus 5.6 cannot use the tool on Amazon Bedrock.**
Amazon Bedrock supports browser use on Claude Fable 5.1, Mythos 5.1, Fable 5, Mythos 5, Opus 5.5, Opus 5, Opus 4.8, Sonnet 5.5, Sonnet 5 and Haiku 5.5. Opus 5.6 is missing from that set, as are Fable 5.2, Mythos 5.2 and Sonnet 5.6. Select one of the ten listed models. Confirm also which Bedrock platform you use, because Amazon Bedrock (bedrock-runtime) has a different list.